A custom connector is how you exercise sign-up from a connector (signing in with Claude, beta) on your test server. Add the test server to Claude as a custom connector and connect it. Once the browser reaches your authorization endpoint, append `&idp_hint=claude` and load the URL again:

```text
https://auth.example.com/authorize?response_type=code&client_id=CLAUDE_CLIENT_ID&...&idp_hint=claude
```

`CLAUDE_CLIENT_ID` stands for the client ID your server uses for Claude. If the endpoint redirects at once, copy its URL from the browser's network panel. If you built a **Continue with Claude** page, click its button.